On Monday morning, the operations lead at a publishing company found that the editing agent had lost everything: past conversations, its notes on house style, and the drafts it had produced. Over the weekend the cluster had moved its container to another node.

The agent was built on the Claude Agent SDK, which by default keeps three kinds of state on the container's filesystem: session transcripts, `CLAUDE.md` memory files, and working-directory artifacts such as those drafts. None of the three survives a container restart, a scale-down, or a move to a different node.

Her team needs storage outside the container for whatever must last. A `SessionStore` adapter persists transcripts across hosts. Memory files and other working-directory artifacts need a separate strategy, for example a mounted volume or an object-store sync.